How much of Jira and Confluence can Claude see through Claude Tag? The answer is set by the Atlassian account behind the connector, because the Jira & Confluence connector has the same read access as that account. An admin who wants Claude limited to particular projects and spaces makes a new account, with an address like `claude@yourcompany.example.com`, and gives it membership in only those Jira projects and Confluence spaces. That dedicated Atlassian account marks the boundary of Claude's access.